Asked whether a lawyer has looked over her company's AI review, an operations director says no. She has no legal training, no lawyer in mind, and no idea what to bring to one.

At its certification gate, the aia-generation skill in the ai-governance-legal plugin (repository anthropics/claude-for-legal) covers this case for a user whose role is Non-lawyer. It tells Claude to generate a one-page brief to take to the attorney. The brief covers the system, the regulatory classification, the risks identified, the mitigations in place, residual risk, open questions, and what to ask the attorney before certifying the AI impact assessment.

To find a lawyer, the skill calls the professional regulator's referral service the fastest starting point. That is the state bar in the US, the SRA/Bar Standards Board in England & Wales, the Law Society in Scotland, NI, Ireland, Canada and Australia, or the local equivalent.